One morning a newsletter editor's automated draft contained a rate-limit error instead of an article summary. The developer had checked only that the run reported success before publishing the text.

In the Claude Agent SDK, a `success` subtype on `ResultMessage` means the loop ended, not that the task was finished. When the loop ends on a failed API request, such as a failed sign-in or a rate limit, the subtype is still `success` and `is_error` is `true`. The `result` field then contains the error text, which can be empty.

Normally `result` holds the final text output, and it is present only on the `success` variant. Both fields need checking before reading it, as in this Python test on a `ResultMessage` named `message`:

```python
if message.subtype == "success" and not message.is_error:
    print(message.result)
```